# Adding Claude to a bike-share dispatch server

The dispatch server for a city bike-share scheme is written in Rust and juggles many open connections from docking stations. Its maintainer wants Claude to write the morning rebalancing briefing, and wants the call to be awaited like the rest of the server's network work, without picking through loose JSON afterwards.

The Anthropic Rust SDK, published as the `anthropic` crate, is the library for reaching the Claude API from a Rust application. Its calls are async, and each request and each response has a type. With a `client` and typed `params` built, a call looks like this:

```rust
let message = client.messages().create(params).await?;
println!("{}", message.text());
```

One caution affects the team's upgrade plans. The SDK is in beta, and until version 1.0 a minor release can include breaking changes.